In Claude for Foundation Models, Anthropic's beta Swift package for Apple's Foundation Models framework, prompt caching is applied by the package itself. The developer does not switch it on and cannot tune it. Two settings in particular are out of reach: the cache TTL (time to live) and the placement of cache breakpoints. Apple's provider protocol has no representation for prompt caching controls, so the package exposes none of them even though caching takes place.